Growth projections that feel optimistic can be checked against what comparable businesses really did. In Claude Academy's financial modeling example, the user asks for year-over-year growth rates of healthcare SaaS companies that started at $50M in annual recurring revenue, taken from the portfolio or from public comparables, and asks whether the modeled path is too aggressive. Claude does that research and judges the forecast as either reasonable or overly optimistic, a step the use case calls validating the growth assumptions.